**Does a local project thread ask before editing files?**

After you let a Claude Code project (public beta) use a folder on your machine, expect Claude to change files and run commands there with no per-action confirmation. That's because the thread, a local Claude Code session started through Remote Control, runs in auto mode. The exception is a computer whose Claude Code has auto mode turned off or doesn't have it available. The thread still runs there, but each permission prompt holds until you open that thread and respond. Replying in the project conversation won't release it.